Transforming contact centers with AI has been the work of ASAPP for more than ten years. The AI model behind the company's customer service solutions is Claude, as Anthropic describes in a Claude Platform case study. That write-up presents ASAPP's GenerativeAgent as a solution powered by Claude, and it says the aim is to let businesses deliver efficient, personalized help to their customers.